Connectors let Claude Cowork work directly with a team's systems during a design system drift review. The user adds one connector for each tool Claude should use and controls permissions and access. GitHub lets Claude read open pull requests that touch UI and post the drift report as a review comment. Figma provides the published library as the source of truth for tokens and components. Slack, which is optional, lets Claude post the daily drift summary to the design-system channel for triage.